Claude Science, currently in beta, equips Claude with research tools such as these three: writing analysis code and running it, searching scientific databases, and connecting to remote compute. These are examples of the tooling it brings for scientific research. The feature is available at claude.ai/science as it rolls out to Pro, Max, Ultra, Team, and Enterprise plans, with Team and Enterprise requiring an Owner or Primary Owner to turn it on.